**The end marker that never shows up**

To know when a command is done, an application running the Claude API bash tool (`bash_20250124`) reads output from its long-lived bash process until a unique marker, the sentinel line, appears. A password prompt or any other command that waits on input never finishes, so that marker is never printed. The application keeps waiting, and the persistent session is blocked with no end. The remedy is a command timeout, a deadline attached to all commands without exception.